A flashcard app lets teachers pick a Claude model from a dropdown whose values were copied from Claude API examples. The backend is now being pointed at Google's Agent Platform, and the developer wonders whether those values can be passed through untouched.

On Claude Models on Google Cloud (Google managed), the answer depends on the model's version. For models earlier than Claude 4.6, the ID takes `@` where the Claude API ID has a hyphen before the snapshot date, which is the date at the end of the ID:

```text
Claude API:      claude-haiku-4-5-20251001
Google managed:  claude-haiku-4-5@20251001
```

Only that one hyphen changes, and the others in `claude-haiku-4-5` remain. Claude 4.6 and later models keep their Claude API IDs on this offering. The developer edits the dropdown values for the earlier models and leaves the newer entries as they are.